How do you drop the tools and prompt lines for a system your store doesn't run from a shopping or merchant agent built on Claude for commerce? In this open-source blueprint, both go away together once the system is switched off. The switch is made with the blueprint's configuration flags, which are meant for teams adapting the reference by hand over their own services rather than through the Claude Code plugin.